A travel agency's itinerary chat has a TypeScript web backend and a C# desktop client, and both show Claude's replies as they are generated. The developers need to know what to catch when a reply breaks off partway with an API error.

Once a Claude API stream has started, errors arrive as error events inside the stream. Every such event reaches the code as a single type per SDK, whatever went wrong. In TypeScript that type is `APIError`, and in C# it is `AnthropicSseException`. Python uses `APIStatusError`, Java uses `SseException`, and PHP uses `APIStatusException`. Go delivers `*anthropic.Error`, and Rust delivers `StreamError::Event`.

So the web backend handles `APIError` around its stream reading, while the desktop client handles `AnthropicSseException`. Inside the handler, each one checks the error's `error.type`, for example `overloaded_error`, to tell cases apart. Both need the latest version of their SDK.